Claude Buddy, Snake and Hello are the apps shipped for M5Stack devices by the m5-onboard skill in the cwc-makers plugin, and they communicate over BLE or USB. The `buddy/device/` directory contains the Claude Buddy BLE client, Snake and Hello together with a custom launcher. To install that directory during onboarding, the known name `buddy` is passed to `onboard.py`, as in `python3 scripts/onboard.py --apps buddy`. A value other than `buddy` is read as a filesystem path by the `--apps` option.